Eliminating global namespaces and replacing deprecated controls are two of the UI5 linter rule categories targeted when an SAPUI5 or OpenUI5 app is modernized with the UI5 Modernization plugin from the claude.com marketplace. Deprecated control replacement falls to the skill `/fix-deprecated-controls`. For global namespace elimination the plugin supplies a pair of skills, `/fix-js-globals` and `/fix-xml-globals`.